A startup selling an automated bug-fixing service needs a cost for one job. A typical job is a 1-hour Claude Managed Agents session on Claude Opus 5.6 with 50,000 input tokens and 15,000 output tokens. Input costs $0.20 at $4 per million tokens, output costs $0.30 at $20 per million, and runtime adds $0.08, for $0.58 USD.

Prompt caching, which reduces the cost of repeated context, lowers that total. If 40,000 input tokens are cache reads, Claude Opus 5.6 bills them at 0.05x its input rate, or $0.008. The other 10,000 cost $0.04, output and runtime are unchanged, and the total is $0.428 USD. Cache read prices differ by model, so 0.05x shouldn't be assumed for another model. On Amazon Bedrock, AWS bills sessions and these rates don't apply.